To answer a WhatsApp Business message, react to it or pass it along, Claude has a separate tool for each action. Forwarding uses `forward_message`, reacting uses `send_reaction`, and replying uses `reply_to_message`. These three come from the LetsBot connector, the Claude marketplace integration for the LetsBot management platform.